# How to choose a grouping for artifact and connector activity

This guide applies to the Claude API's beta organization Analytics API, where artifact activity and connector activity accept the same three grouping dimensions.

**Step 1: Identify the object being grouped.** For artifact creation it is `BetaAnalyticsArtifactActivity`, which describes one (`artifact_type`, `is_shared`) bucket on a given day. For connectors it is `BetaAnalyticsConnectorActivity`, which carries per-connector activity data for a given day.

**Step 2: Pick a dimension.** Artifacts use `BetaAnalyticsArtifactGroupBy` and connectors use `BetaAnalyticsConnectorGroupBy`. The two are separate types, yet each lists `"product"`, `"rbac_group_id"` and `"user_id"`.

**Step 3: For artifacts, set `group_by[]`.** The three forms are:

```
group_by[]=product
group_by[]=user_id
group_by[]=rbac_group_id
```

**Step 4: Read grouped artifact counts within their cut.** Grouping splits every artifact row further by the flat group keys, and the counts are scoped to that cut. With `group_by[]=user_id`, for example, a row's counts cover one user's part of a bucket and not the whole bucket.

**Step 5: For connectors, know the per-product metrics types.** A single connector's activity on a given day is described product by product. `BetaAnalyticsConnectorChatMetrics` covers Claude.ai, `BetaAnalyticsConnectorClaudeCodeMetrics` covers Claude Code, and `BetaAnalyticsConnectorCoworkMetrics` covers Cowork.